Comparing customers by request count, token count and your own cost over the last 28 days is possible without code in the Claude Platform OAuth beta. The figures are labeled **Requests**, **Tokens** and **Your spend**, and a click on one profile offers windows of 7, 28 or 90 days. They appear on the Claude Console's User profiles page (https://platform.claude.com/customers/user-profiles). Linked customers are also listed on the app's **Overview** tab.